**Should my eval runner calculate dollars per case for the `/claude-api hillclimb` status table?**

No, the runner does no cost math. Its job is to record `model` and `usage` on every row of `results.jsonl`, the per-case results file, and `cost_usd` gets derived afterwards.

There are two routes. If the full report viewer is on disk, it performs the derivation. If it isn't, you compute `cost_usd` for each row at the time you report, using the model's prices and charging cache writes at 1.25× the input price. Judge usage counts too when a row has `judge_model` and `judge_usage`. The `$/run` and `spend` figures in the loop's status table are produced from this derived cost.